An Android engineer at a retailer has to add a support channel to the store's app with the Zoom Contact Center SDK. She needs to know where setup belongs and how to shut things down afterwards.

According to the samples validation in the contact-center skill of the partner-built Zoom plugin for Claude, the confirmed Android native lifecycle has four parts. Initialization happens in `Application.onCreate`. The service's `init` is called with a `ZoomCCItem`. The channel is presented with `fetchUI`. On cleanup, the app calls `logoff` and `releaseZoomCCService`.

Following that pattern, the engineer puts her setup code in `Application.onCreate`, passes a `ZoomCCItem` when she initializes the service, and includes both cleanup calls. The Android package among the plugin's validation references is `android-zccsdk-5.2.0.zip`.